**Should I swap `anthropic-java` for `anthropic-java-mcp` in Gradle to get the MCP helpers?**

Add it next to the base dependency instead of swapping. Anthropic's client-side MCP helpers for Java, which convert Model Context Protocol types into Claude API types, live in the separate `com.anthropic:anthropic-java-mcp` artifact. It goes alongside `com.anthropic:anthropic-java`. With both at version 3.27.0, the Gradle lines are:

```kotlin
implementation("com.anthropic:anthropic-java:3.27.0")
implementation("com.anthropic:anthropic-java-mcp:3.27.0")
```

Maven takes the same two dependencies, each with the `groupId` `com.anthropic`. Check your JDK first: `anthropic-java-mcp` requires Java 17 or later. The base SDK supports Java 8, so a project that works on Java 8 today has to upgrade before it can use the helpers.